**Locating Claude's access settings and channel manager roles for Claude Tag**

An admin looking for the roles made for channel managers finds them on the Roles page in organization settings, collapsed into one section underneath the roles that belong to the organization itself. An admin managing Claude's access works across four tabs named Channels, Connectors, Bundles, and Skills and plugins. Both layouts arrived on October 16, 2026 as Claude Tag changes in the Claude Code 2.1.302 release.